# Pre-launch checklist: prompt caching for a Claude API service

Prompt caching on the Claude API is a prefix match. The request is rendered as `tools`, then `system`, then `messages`, and a `cache_control` marker (a breakpoint) stores the bytes up to that point for reuse. Work through these checks in order before shipping.

**1. Is there anything to reuse?** Compare two typical requests from the top. If they already diverge in the first 1K tokens, as when each call opens with a different one-off document, no shared prefix exists. Omit `cache_control` on that endpoint, because every call would be charged the cache-write premium and none would ever read an entry back.

**2. Are the three structural decisions settled?** The system prompt should be frozen, the tool set and model should stay fixed for the whole conversation, and side calls such as summarization should reuse the parent's exact prefix. These choices outweigh marker placement, so breakpoint tuning waits until they are done.

**3. Is the tool list constant?** Tool definitions occupy position 0. Adding one, dropping one or shuffling the order invalidates the entire cache. A product with "modes" keeps one tool set and either states the mode in message content or gives Claude a tool that records the transition.

**4. Is the tool order deterministic?** Sort by name before sending. In Python:

```python
tools = sorted(all_tools, key=lambda t: t["name"])
```

Without this step, two requests holding the same tools in a different order begin with different bytes.

**5. Only now, place breakpoints.** Put them at the boundaries between stable and changing content, for example on the last system text block, which caches tools and system together.